Support for `computer_20251124`, the earlier computer use tool on the Claude API, continues on the models and platforms that offer it. It is a beta tool, requested with `computer-use-2025-11-24`, and its entry carries a name and display dimensions (the sizes here are sample values):

```json
{"type": "computer_20251124", "name": "computer", "display_width_px": 1280, "display_height_px": 800}
```

A request that includes this entry cannot also include the computer toolset `computer_toolset_20260801`. Some models reject the earlier tool, for example Claude Opus 5.6 and Claude Sonnet 5.6, which return a 400.